**The user typed something mid-run. Can I send it with my tool results?**

*I understood that async tools on the Claude Messages API let Claude answer users while work runs, so I forward chat text immediately. Does that still hold when a server tool call is pending?*

Not at that moment. Claude can respond to the user while your own async custom tool runs, but three kinds of unfinished work restrict the next message: a server tool call, an MCP connector call, and a run of Claude's code under programmatic tool calling. While any of these is unfinished, `tool_result` blocks are the only content allowed in the `user` message.

Queue the user's text in your application. Check each response, and send the text once a response leaves none of those calls or code runs unfinished.